**Allowed values for a plugin marketplace default, and can I clear it later?**

*Which values are valid? And can I unset it afterward?*

In the Claude API's Plugins API (Claude Enterprise organizations only, and not those with HIPAA readiness enabled), the Update Plugin Marketplace endpoint reads the default from the body parameter `default_installation_preference`, of type `BetaPluginInstallationPreference`. Four values are valid: `required`, `auto_install`, `available` and `not_available`. A body looks like this:

```json
{
  "default_installation_preference": "auto_install"
}
```

You can't unset it. Once a marketplace has a `default_installation_preference`, you may switch it to another of the four values with a new `POST /v1/organizations/plugin_marketplaces/{marketplace_id}` request, but the default cannot be removed.